**Q: Am I right that AgentControl in the LaunchDarkly plugin can set up a model-as-grader check on an agent that's already live?**

That's correct. Besides creating agent configs and their variations, the AgentControl skills in the LaunchDarkly plugin for Claude add online evals with custom LLM-as-a-judge evaluators, meaning a language model acts as the judge of quality. The plugin's listing gives the purpose as watching quality in production. Its example request for this is "Add an online eval to my support-bot agent config," where support-bot is the agent whose config gets the eval.